The repository that a university research programmer maintains contains her lab's own code alongside copied-in libraries and generated files. She is preparing a port and isn't sure which of these belong in the picture of what depends on what, or how far to trust a newly written parsing script.

Under the Claude Code Migration Kit's prompt `prompts/01-dependency-map.md`, the dependency map covers in-repo files only. Third-party, vendored and generated code count neither as edges (recorded dependencies) nor as misses (dependencies the script overlooked). The prompt also sets working rules for the script that builds the map. Claude trials it on five files and checks the output by hand before running it on everything. The script is kept fast, because it will be re-run constantly. It gets committed, and the map is written to a known path.